**A dashboard loses its title and version columns**

Owen keeps a Blazor dashboard that shows each of his department's Skills by title and stores a timestamp number to look up a particular version. After he updated the Anthropic C# SDK, the title, latest-version and timestamp properties all failed to compile.

Version 12.44.0 (2026-08-27) changed these properties in the beta Skills service, `client.Beta.Skills`:

- `BetaSkill`, the Skill object, switched to `DisplayName` from `DisplayTitle`. The same rename applied to `SkillCreateParams`.
- `BetaSkill` switched to `LatestVersionID` from `LatestVersion`.
- `BetaSkillVersion`, a version of a Skill, became addressed by its `ID`, which has the form `skver_…`. The Unix-timestamp `Version` property was removed.

Owen renames the first two properties, including in his creation form, and stores each version's `skver_…` `ID` in place of the timestamp.